Quick entry is a small Claude window in the Claude desktop app that opens on top of whatever app is in use. On a Mac, double-tap Option and type a question. On Windows or Linux (beta), use the shortcut set in Settings instead. Another way in is the Claude icon in the menu bar on a Mac or the system tray on Windows, which the Menu bar or System tray setting in Settings turns on or off.